A school district planner hands out enrollment charts on paper at board meetings, and the office copier prints only in black and white. At the last meeting, pale lines vanished into a shaded background, and members had to guess which unlabeled dot was their school.

Each of those problems matches a point in the general accessibility guidance of the data-visualization skill, which belongs to Anthropic's Data Analyst plugin. The guidance calls for sufficient contrast between data elements (the lines, bars and points) and the background. It says to avoid conveying information only through spatial position and to add labels. It also asks the chart maker to consider printing: "does the chart work in black and white?"

Applied here, the planner darkens the lines or removes the shading, writes school names beside the dots, and checks a black-and-white copy before the meeting.